`MessageContentParam`, with the beta counterpart `BetaMessageContentParam`, is the message content type in both the PHP SDK and Ruby SDK v2 for Claude API version `2026-10-21`. In PHP the pair replaces `MessageParam\Content` and `BetaMessageParam\Content`, and PHPStan types follow, so `ContentShape` becomes `MessageContentParamShape`. In Ruby the pair replaces `MessageParam::Content` and `BetaMessageParam::Content`, except that a system message uses `SystemMessageParam::Content` or `BetaSystemMessageParam::Content`.